**How to begin the Bedrock Edition of Anthropic's prompt engineering tutorial**

These steps cover the first stage of Anthropic's Prompt Engineering Interactive Tutorial - Bedrock Edition, found in the anthropics/courses GitHub repository.

1. **Open `01_Basic Prompt Structure`.** The tutorial's README sends learners here when they are ready to begin. The course has 9 chapters and an appendix of more advanced methods, and it is intended to be worked through in chapter order.

2. **Read the lesson.** Every chapter is made of a lesson and a set of exercises.

3. **Experiment in the Example Playground.** At the bottom of each lesson is an area called the "Example Playground". You are free to try out that lesson's examples there and to see for yourself how a change to a prompt changes Claude's response.

4. **Do the exercises and check your work.** The README links to an answer key kept in a Google Sheets spreadsheet. That key is structured for what the README calls "1P API requests", but the README states that the solutions are the same for the Bedrock Edition.

5. **Finish the Beginner level.** It has three chapters. After Chapter 1, Basic Prompt Structure, continue with Chapter 2, Being Clear and Direct, and then Chapter 3, Assigning Roles.